The operating expenses block of the income statement template in Anthropic's initiating-coverage skill (financial-services repository, Task 2, Step 4) lists four items. Total R&D (research and development), Total S&M (sales and marketing) and Total G&A (general and administrative) each have a % of revenue row beneath them. Depreciation & Amortization is the fourth item. Together they sum to Total Operating Expenses, which is also shown as a % of revenue.